**Q: Our network only allows egress to the LLM gateway. How do I stop Claude Code's background requests, and what's the catch?**

Set `CLAUDE_CODE_DISABLE_NONESSENTIAL_TRAFFIC=1` next to your gateway variables, either in the same shell exports or in the settings file's `env` block.

```bash
export CLAUDE_CODE_DISABLE_NONESSENTIAL_TRAFFIC=1
```

```powershell
$env:CLAUDE_CODE_DISABLE_NONESSENTIAL_TRAFFIC = "1"
```

Two side effects come with it. Auto-updates stop, so arrange another way to update, such as a package manager or managed distribution. The fast mode availability check is also suppressed, and on the Anthropic API `/fast` may then report that fast mode is unavailable. That can be restored with the configuration for using fast mode behind proxies and LLM gateways. WebFetch's domain safety check and the plugin marketplace addition stay on.